**Daily and weekly reports compared: Atlan's AEO Skills plugin**

Two of the six skills in "AEO Skills: AI Visibility Audit and Reports", Atlan's plugin in the Claude marketplace, are recurring reports: `daily-ai-visibility-report` and `weekly-ai-visibility-report`. The other four are `aeo-audit`, `ai-citation-tracker`, `ai-crawler-check` and `ai-visibility-setup`. AEO is short for answer engine optimization.

The plugin's listing gives the two reports different jobs.

| | `daily-ai-visibility-report` | `weekly-ai-visibility-report` |
|---|---|---|
| Subject | The watched pages, rechecked | AI citations and brand mentions |
| What it looks for | Blocked AI crawlers, noindex tags and weak answers | Competitors cited instead |
| View over time | Says what changed | Says whether past fixes worked |
| Matching requests | A daily AEO or AI visibility report | A weekly AEO report, AI share of voice, or sharing a report |

The daily report also names one thing to improve. Its attention is on the condition of the pages themselves, while the weekly report covers citations, mentions of the brand and the competitors that AI answers cite in the site's place.

A separate skill, `ai-visibility-setup`, establishes the tracking. It creates a watchlist of pages and questions, reminders and a schedule. Search Console or GA4 data can be added during setup, and that data is optional. The listing points users to this skill when they want to monitor AI search or add search data.